**C# here, and every budget example I find uses snake_case. What are the fields called for me, and what values do they take?**

In C# and Go, the cap field of a Claude Managed Agents (beta) session budget is `MaxListCost`. Java and PHP spell it `maxListCost`, and the snake_case form that you see in Python is `max_list_cost`.

The budget object (`Budget` in C# and Go) has two fields. `type` (`Type`) is always `"limit"`. The cap holds `amount` (`Amount`), a string of whole US cents where `"500"` is $5, and `currency` (`Currency`), an uppercase ISO-4217 code. `USD` is the only supported currency, so the amount is the one value you actually choose.